# How to turn off and clear saved SSH passwords in Claude Desktop on Windows

With the OpenSSH client, Claude Desktop on Windows shows a **Remember password for `<host>`** checkbox in the sign-in dialog when the host of an SSH remote session asks for the account password. Turning the feature off and deleting stored passwords are two separate jobs.

## Turn the feature off

1. Add the key `disableSshSavedPasswords` with the value `true` to Claude Code managed settings on the device. Don't try to send it from the Enterprise Admin Console or a bootstrap server, since neither can deliver this setting.
2. Do this before devices start to use the OpenSSH client.

Once the setting is on, the checkbox is gone from the dialog and the app stops using saved passwords when it connects to a host. Passwords saved earlier aren't deleted.

## Delete a password that was already saved

The user does this in the app:

1. Open the environment picker, hover over the connection, and click the gear icon.
2. If **Edit connection…** appears, click it.
3. Click **Forget**, next to **Password saved**.

On versions earlier than Claude Desktop 18.19841.0, **Forget** may be hidden. The user then removes the connection instead. If the connection comes from `sshConfigs`, update Claude Desktop.

## Remove the connection

Removing a connection in the app deletes its saved password as well, with one exception. If another connection in the app shares both the **SSH host** and the **SSH port**, the password stays.